A treasury analyst at a crypto fund opens a wallet audit and finds lending and liquidity-pool holdings scattered among ordinary token rows. She wants the two kinds of holdings kept apart.

The tres-asset-balance-validation skill, part of the TRES Finance plugin for Claude Code, compares wallet balances in TRES Finance against DeBank and builds a discrepancy report. It marks visual separation of DeFi positions as critical, and every wallet card must contain two distinct sections in a fixed order:

1. A DeFi Positions section at the top, drawn as a dedicated purple box with a `#1a1033` background and a `#7c3aed` border. It holds all position-related rows.
2. The regular tokens table below it, with the standard token balance comparison rows.

The analyst therefore reads the underlying tokens of her LP, staking and lending positions first, and the plain balances underneath.